**Can I generate my Managed Agents webhook subscription list by crossing every resource with created, updated, archived and deleted?**

That would produce names that don't exist. The `data.type` values follow a `resource.event` pattern over eight prefixes: `session`, `vault`, `vault_credential`, `agent`, `deployment`, `deployment_run`, `environment` and `memory_store`.

Six of them (vaults, vault credentials, agents, deployments, environments and memory stores) each have `.created`, `.archived` and `.deleted`. The rest is uneven. `.updated` exists only for sessions, agents, deployments and environments, and `memory_store.updated` is deliberately absent. `deployment_run` has `.started`, `.succeeded` and `.failed`. Sessions have status, thread, budget and outcome events plus `.updated` and `.deleted`.

Webhook types are a separate namespace from SSE event types such as `session.status_idle`, so don't reuse SSE constants in the handler.